`APIUserAbortError` and `AnthropicError` are the two Anthropic TypeScript SDK errors that involve neither a failed connection nor an error response from the Claude API. The first follows a cancellation: an `AbortSignal` passed in the `signal` request option was aborted, or `abort()` was called on a `client.messages.stream()` stream. The second means that the SDK itself failed, for example by refusing a long non-streaming request. They behave differently under a check for `APIError`, which matches `APIUserAbortError` and does not match a plain `AnthropicError`.